**A Stop button that does nothing at the budget cap**

A user presses Stop in an app just after its Claude Managed Agents session paused at the budget cap. The app posts its event to `POST /v1/sessions/{id}/events`, the event is accepted, and then nothing changes and nothing shows on the stream. This is expected behavior for a session in a budget pause: the `user.interrupt` event is ignored there. An interface that waits to see the interrupt echoed before updating the button will never receive that echo.